**My event handler for Claude Managed Agents replies the same way to every tool call that's waiting on me. One reply type is enough, isn't it?**

No, there are two, and the kind of call decides which one you send:

- A call whose `evaluated_permission` is `ask` is resolved by sending `user.tool_confirmation`.
- A custom tool's call (`agent.custom_tool_use`) is resolved by sending `user.custom_tool_result`.

Have the handler branch on those two cases. A plain `user.message` is no substitute, because a session waiting on you with `stop_reason: requires_action` returns a 400 for it unless the session has async tools. Watch for disconnects as well: the event stream has no replay, so a call that was pending when the stream dropped deadlocks the session unless you fetch `GET /v1/sessions/{id}/events` on reconnect and dedupe by event ID.